Code execution became free on the Claude API on February 17, 2026, under one condition: it had to be used with web search or web fetch. The feature runs code in a sandbox, which improves model capability and token efficiency. Standalone use, meaning code execution without either web tool, fell outside the free offer and has its own pricing.